A developer maintaining a newsletter agent finds that `send_campaign` ran although his approval callback never logged anything. The tool sits on an in-process MCP server in the TypeScript Agent SDK, it carries a strict per-tool policy, and the agent loads a plugin that contains a mod.

The policy is the `permission_policy` field of an `McpServerToolPolicy` entry (Agent SDK v0.3.301 or later, Claude Code v2.1.301 or later). It governs the calls that Claude makes: `always_ask` requires approval for them and `always_deny` blocks them. Under either value, a mod's own call to the tool can run without the application's approval.

Switching from `always_ask` to `always_deny` therefore doesn't close this path. When tracing the unexpected call, he checks whether the plugin's mod called the tool itself. Under `always_ask`, a mod in a loaded plugin can also approve a call that Claude makes.